Deep into a marathon refactoring session, Ingrid copies the five-letter code from her chat app exactly and replies `yes` with it. She checks the spelling twice. Claude Code's terminal dialog still doesn't close.

She is using permission relay through a Claude Code channel, an MCP server that forwards tool approval prompts to chat and sends verdicts back. If the format and the ID are both right, one more cause is possible: an earlier prompt in the same session had the same request ID. Once an ID repeats, Claude Code drops any channel verdict carrying it, so that a reply meant for one prompt can't approve the other. Resending won't help, and Ingrid has to answer this prompt at the terminal.

An ID is five random letters, so a repeat is rare. Channels are in research preview, and Team and Enterprise organizations must explicitly enable them.